Before launching a chat assistant for a travel-booking site, a developer lists her worries: hinting at unannounced destinations, agreeing to refunds, recommending a rival. She wants a starting set of rules for her Claude prompt.

Anthropic's customer support guide for Claude offers five guardrails, or dos and don'ts, for its Acme Insurance bot:

```python
ADDITIONAL_GUARDRAILS = """Please adhere to the following guardrails:
1. Only provide information about insurance types listed in our offerings.
2. If asked about an insurance type we don't offer, politely state
that we don't provide that service.
3. Do not speculate about future product offerings or company plans.
4. Don't make promises or enter into agreements it's not authorized to make.
You only provide information and guidance.
5. Do not mention any competitor's products or services.
"""
```

Rules 3, 4 and 5 address her three worries in turn. Rules 1 and 2 limit information to listed offerings and call for a polite decline otherwise. She can reword those two rules to refer to trip types.